Locating a case from a citation, or from a messy reference, is something Claude can get help with through the Descrybe Connector. Pulling the authorities out of pasted text is another task that the Descrybe Legal Engine listing in the Claude marketplace credits to this U.S. primary law connector. The tool names corresponding to this work are `find_case_from_reference` and `extract_case_references`.